**I can't install the `ant` CLI on this machine. Can I set up Claude Managed Agents from the Python SDK, ideally in one script?**

You can. The SDK fallback to `ant apply` is a one-time step: call `environments.create()`, then `agents.create()`, and save the IDs.

The risk in a single script is putting `agents.create()` and `sessions.create()` in the same unguarded block. An agent is a reusable, versioned config, while a session is one run, so that layout creates a new agent on every run. It is the #1 Managed Agents anti-pattern. Guard the creation:

```python
if not os.getenv("AGENT_ID"):
    # ONE-TIME SETUP - run once, save the IDs
    # environments.create() -> agents.create()
    ...

# every run: load the saved IDs, then sessions.create()
```